`with()` converts an enum case to its value when storing it in v1 of the Claude API PHP SDK, the release for API version `2026-10-21`. Setters such as `withAllowedCallers()` do the same. Earlier versions kept the case exactly as it was passed.

```php
$tool = CodeExecutionTool20250825::with(allowedCallers: [AllowedCaller::DIRECT]);

// False in v1, and nothing throws
in_array(AllowedCaller::DIRECT, $tool->allowedCallers, true);
```

The failure is silent: a comparison between the read-back property and the case evaluates to false with no exception. Compare with the case's value instead.